**Checklist before sending a billing policy**

To control who pays for a Claude API request under linked billing (beta), an app can send `billing_policy`. Verify two things first: that none of its fields is missing or invalid, and that the request carries the beta header. Either mistake produces a `400 invalid_request_error` with no error code to tell them apart. The header value to include is `user-profiles-billing-2026-10-01`.